A bootcamp student clones the road trip planner from anthropics/claude-quickstarts and asks Claude to help get it running, worried that the assistant will make up parameter names. The quickstart's CLAUDE.md gives Claude an order to follow whenever a user asks to set up, run or debug it. First, Claude invokes `/claude-api`, which loads the Managed Agents API reference covering agents, environments, sessions, events, vaults, credentials and webhooks. That reference is the source of truth for any SDK call Claude writes or edits in the project, and the file says plainly, "Don't guess field names." Second, Claude reads `skill.md` and walks the user through it in order. That file holds the key signups, the provisioning step, a pointer to the four README steps, and the debugging table.